**Undecryptable search content in a Claude Code conversation**

When a Claude Code conversation's history includes hosted web-search content that the Claude API can't decrypt, the API refuses the request with a 400. That refusal is worded ``Invalid `encrypted_content` in `search_result` block``, ``Invalid `encrypted_index` in `text` block`` or `Failed to decrypt web search result content`. A hosted code execution program that read those results also has its output encrypted, and a refusal over that output reads ``Invalid `encrypted_stdout` in `encrypted_code_execution_result` block``.